A founder building a ticket resale app wants new members to confirm their identity by entering a short code at signup. She has also read that her messaging numbers go through a registration process, and she is unsure how to work through it.

Both jobs appear in the marketplace listing for the Twilio plugin for Claude Code. The listing says the plugin helps developers verify users with OTP, meaning a one-time passcode, which matches her signup step. It also says the plugin helps them "get through A2P 10DLC and toll-free registration," naming two kinds of registration. The help comes through what the plugin includes: Twilio's skills, whose listed coverage has Verify and Compliance among its topics, and the Twilio docs MCP server. She can find the plugin on the Claude plugin marketplace at claude.com/marketplace/plugins/twilio-developer-kit.